**`plugin_not_available` and the content scan**

`plugin_not_available` (`400`) means that an added ID names no plugin your organization can add to a Bundle. The Claude Tag API, a beta for Claude Enterprise organizations only, sends this message:

```text
plugin_ids: names a Plugin that is not available to the organization
```

Right after an upload, retry once the plugin's content scan finishes. In general, check each ID in `error.details.plugin_ids` against the conditions for adding plugins.